Twenty-three documents describe Claude models in detail in Anthropic's list, split into 21 system cards and 2 model cards. Of those links, 22 point to www.anthropic.com, and the remaining one opens a PDF on www-cdn.anthropic.com. A developer who doesn't remember a particular card's address can find all of them collected at https://platform.claude.com/docs/en/resources/overview, the Claude Platform documentation page titled "Model cards".